A graduate student writing about technology in aid work wants one real example of a large relief organization using an AI model on messages from the people it serves. Prosper Global fits. It is a large global humanitarian organization, based in North America, that runs more than 200 programs across 30+ countries. A Claude for Nonprofits case study describes its work with Claude, Anthropic's AI model. The example centers on CARM, the Community Accountability Reporting Mechanism, through which people served by Prosper Global can ask a question, make a suggestion, or report that something has gone wrong. Claude helps CARM teams with three jobs on that feedback: translating it, tagging it by theme, and grading its severity. At the time of the case study, this use of Claude was still being piloted.